**How-to: check a fast-changing status page with web fetch (Claude Python SDK)**

A status page changes quickly, and Claude's web fetch tool caches results automatically to improve performance and cut redundant requests. Cached content might be older than what the URL now serves, and the cache's behavior may change over time.

**1. Bypass the cache.** The `use_cache` parameter defaults to `true` and requires `web_fetch_20260309` or later. Azure-hosted Microsoft Foundry deployments support only `web_fetch_20250910` and lack it. Bypassing adds latency, so reserve it for rapidly changing sources or explicit requests for fresh content.

```python
client = anthropic.Anthropic()

response = client.messages.create(
    model="claude-opus-5-6",
    max_tokens=4096,
    messages=[
        {
            "role": "user",
            "content": "Report the current state shown at https://example.com/status",
        }
    ],
    tools=[
        {
            "type": "web_fetch_20260309",
            "name": "web_fetch",
            "max_uses": 5,
            "use_cache": False,
        }
    ],
)
print(response)
```

**2. Keep the address valid.** Use a well-formed HTTP(S) URL of at most 250 characters. A malformed URL or another scheme returns `invalid_tool_input`, and a longer URL returns `url_too_long`.

**3. Record what came back.** In a successful `web_fetch_tool_result` block, `content` has type `web_fetch_result`. Store `url` to know which address was fetched and `retrieved_at` to know when. The inner `content` field is the document block with the page.

**4. Separate the operational failures.** Only `url_not_accessible` reports an HTTP error while fetching the content. The code `too_many_requests` means a rate limit was exceeded, `max_uses_exceeded` means the maximum number of web fetch uses was exceeded, and `unavailable` means an internal error occurred.